**Q: I opened our shared Claude Code cloud environment and it already shows Limited with the right domains. Sessions still can't reach any of them. We have the unified HIPAA configuration applied. There's nothing for me to change, so what now?**

Save it anyway. Sessions in a shared cloud environment get none of its domains until an Owner saves that environment with the unified HIPAA configuration applied, so settings that look correct have no effect before that save.

As an Owner, open the environment for editing on the **Cloud environments** page in admin settings, confirm **Limited** and the domains, and save, even if everything was already set. Accept the notice if one appears. After you save, the developer starts a new session in the shared environment.